Your Anthropic account team should hear from you before you link certain cloud accounts in the Verification Portal. Contact them if the account already has zero data retention (ZDR) or a data retention exemption. Do the same if another of your Anthropic organizations uses the account, for example the one behind Claude Platform on AWS or Claude Models on Google Cloud (Anthropic managed). An AWS GovCloud (US) account, or its associated standard account, is a further case.